Jamal maintains a music school's lesson page, where a call runs beside the sheet music. Teachers report that sessions sometimes end unexpectedly, and he wants the page to notice when the link to the call closes and note why.

The page is built with Component View in the Zoom Meeting SDK for Web. For that view, the Zoom plugin's error reference in Anthropic's knowledge-work-plugins repository subscribes to the `connection-change` event on the client:

```javascript
client.on('connection-change', (payload) => {
  if (payload.state === 'Closed') {
    console.error('Connection closed:', payload.reason);
  }
});
```

A `payload.state` equal to the string `'Closed'` signals a closed connection, and `payload.reason` gives the reason. This differs from Client View, which uses `ZoomMtg.inMeetingServiceListener('onMeetingStatus', ...)` with numeric status values. Jamal adds the `client.on` handler and reads the logged reasons when the next report arrives.